**Incident review: an unset variable broke a nightly Compliance API job**

**Summary.** A shell job that reads the Activity Feed from the Claude Compliance API began failing with a 400 `invalid_request_error` after a configuration change set its version variable to a value that is not an available API version.

**First suspicion: the key.** The job had recently moved from an Admin API key to a Compliance Access Key, the key type with scoped permissions. That change was harmless. With the Compliance API enabled, both key types support retrieving, filtering, and paginating the shared Activity Feed, and the new key had `read:compliance_activities`.

**Actual cause.** `anthropic-version` must be present on every request and must name an available version. When the value is unavailable or empty, all endpoints respond with a 400 `invalid_request_error`.

**A fix that was rejected.** One engineer proposed deleting the header. Omission has two outcomes depending on the endpoint: some return the same 400, while the remainder treat the request as version `2023-06-01`. The script would then depend on which endpoint it happened to call. Sending the header every time lets identical code work across all endpoints.

**Fix applied.** The version is now written into the call:

```bash
curl --fail-with-body -sS \
  "https://api.anthropic.com/v1/compliance/activities?limit=1" \
  -H "x-api-key: $ANTHROPIC_COMPLIANCE_ACCESS_KEY" \
  -H "anthropic-version: 2026-10-21"
```

**Follow-up.** The alert said only "request failed", which sent the first hour of debugging toward credentials. Alerts now include the HTTP status and response body. The runbook lists the statuses commonly returned by the Compliance API, namely 400, 401, 403, 404, 409, 429, and 5xx, so the on-call engineer can tell them apart.